**Incident review: a reviewer's fix erased an agent's note**

*Setup.* An internal review tool let staff correct entries in a Claude Managed Agents memory store (beta), the cross-session memory used by a coding agent. The tool was written with the Python SDK.

*What happened.* A reviewer opened a formatting memory and spent some time rewording it. Meanwhile a session with `read_write` access changed the same memory. The reviewer then saved, and the tool sent a plain update that replaced the agent's text.

*How it was diagnosed.* Retrieving the memory showed only the reviewer's wording, because `GET /v1/memory_stores/{memory_store_id}/memories/{memory_id}` always returns the latest version. The evidence was in the history. Every mutation writes an immutable memory version (`memver_...`), and the version endpoints show who changed what and when, so both writes were visible there.

*Root cause.* Nothing tied the save to the state that the reviewer had read.

*Fix.* The tool now uses optimistic concurrency. It keeps the `content_sha256` value of the memory it read and sends that hash as a precondition:

```python
mem = client.beta.memory_stores.memories.retrieve(
    memory_id,
    memory_store_id=store.id,
)

client.beta.memory_stores.memories.update(
    memory_id=mem.id,
    memory_store_id=store.id,
    content="CORRECTED: Always use 2-space indentation.",
    precondition={"type": "content_sha256", "content_sha256": mem.content_sha256},
)
```

Here `memory_id` identifies the entry the reviewer opened and `store` is the memory store. The update takes effect only when the hash of the stored content still equals the one supplied. If another write arrived in between, the hashes differ and the change isn't applied. The tool then reads the memory again, shows the reviewer the fresh text, and retries against that state.